**`Anthropic::Streaming::MessageStopEvent` (Anthropic Ruby SDK)**

`Anthropic::Streaming::MessageStopEvent` is yielded when a full `Message` object has been accumulated from a stream in the Anthropic Ruby SDK. The event carries the result: `event.message` is that `Message`. You meet it while iterating the `MessageStream` that `client.messages.stream` returns, usually in a `case` branch like this one.

```ruby
stream.each do |event|
  case event
  when Anthropic::Streaming::MessageStopEvent
    event.message  # Message
  end
end
```